**Storing more than the reply text**

The database behind a language-exchange app has one column per assistant turn, holding a plain string. Once the team lets `claude-sonnet-5-5` reason before replying, responses from the Claude API carry pieces that fit nowhere in that schema.

Those pieces belong to thinking, the feature in which Claude reasons before it answers. A response can include two kinds: thinking blocks and redacted thinking blocks. Such blocks have summaries and signatures, they can be streamed, and an application can send them back to the API. The team therefore needs storage and parsing that recognize both kinds and keep them available for later requests.

Sending them back affects the bill. A thinking block that stays in the context counts as input at the length of the full thinking, not of its summary. A block that the API strips or drops isn't billed.